**Q: Our shop takes payments through Pine Labs, and I spend my mornings clicking through different dashboards. Is there a way to just ask Claude about our numbers?**

Yes. Pine Labs Payments Assistant, a plugin listed in the Claude marketplace, connects Claude to your Pine Labs merchant account. After it is connected, you ask questions about your payments data in plain language and get answers without switching between dashboards. The data it covers includes orders, transactions, settlements, subscriptions and success rates, so you could ask about the status of an order or how your transactions have performed recently. The plugin also gives integration help to developers who are working with Pine Labs.